A content lead has two wishes for her AI translations: they should sound like her brand, and something should tell her which ones a human still needs to check. She asks what Lokalise, the localization platform, had planned on either point.

The Lokalise case study on claude.com named both as next steps. The first was using retrieval augmented generation (RAG) to tailor translations to individual customers' styles and context, further improving personalization and accuracy. The second was using Claude to evaluate translation quality through the Multidimensional Quality Metrics (MQM) framework.

The MQM evaluation was meant to help customers decide which translations need review and which are ready for immediate publication. Both items were stated as plans when the case study was written, and it did not describe them as delivered features.